**Writing the teardown section of our runbook for Claude Admin API sessions. Is there one `ant` command that resets the active profile for everyone?**

No, the runbook needs two branches, because the right command depends on whether the person has a profile other than the one they signed in under.

With another profile, they reactivate the one that was active before the admin sign-in, which `ant profile list` marked with an asterisk at that time. If it was `default`:

```bash
ant profile activate default
```

With no other profile, they run the following so that the admin profile doesn't stay active:

```bash
ant auth logout --all
```

State its effect plainly in the runbook: it revokes the tokens on the server and removes every profile and credential.